**Linking search queries to Zoom users in an image search bot**

To record who searched for what and when, a Zoom Team Chat image bot can keep one row per user and one row per search. Zoom's sample ties the two together with a foreign key and stamps each search row by default:

```sql
user_id INTEGER,
query TEXT,
timestamp DATETIME DEFAULT CURRENT_TIMESTAMP,
FOREIGN KEY (user_id) REFERENCES users(id)
```

Those lines belong to the `searches` table, which also has `id INTEGER PRIMARY KEY`. The referenced `users` table contains `id INTEGER PRIMARY KEY`, `zoom_user_id TEXT UNIQUE` and `preferences TEXT`. This two-table design is the schema of unsplash-chatbot, as documented in the Zoom plugin's Team Chat samples reference.